Ravi runs a platform team's Slack channel and posts a hand-written list of unresolved discussions each weekday morning. It takes him twenty minutes, and on days when he is out, nobody does it. He wants the list to appear on its own at nine.

Claude Tag can take this over as a scheduled daily rollup, which is a recurring summary set up with one Slack message. In the team channel, which Claude must be in, Ravi posts:

```text
@Claude every weekday at 9am, post a summary of open threads in this channel and anything that looks like it's waiting on someone.
```

The message gives the schedule (every weekday at 9am), the scope (this channel), and the content (open threads plus anything waiting on someone). The rollup works on Slack history alone and needs no connections. Ravi can list or cancel the scheduled work later.